`time_bucket_width` is optional and has no default value in Claude Platform's Usage and Cost Analytics API (beta). Omit it, and every combination of `group_by[]` values collapses into a single row that totals the full range. Set it to `1m`, `1h` or `1d`, and the data is divided by minute, hour or day. Buckets with no data get no row at all. Setting the parameter also makes `ending_at` required.